**Summarizing at 150K tokens with caching left on**

Suppose a Python agent loop on the Claude API should keep prompt caching active and have its older turns summarized when history passes the default 150K input tokens. Collect these keyword arguments and send them on every turn through the beta endpoint (`MODEL` is your model ID, `messages` the conversation):

```python
kw = dict(
    betas=["context-management-2025-06-27", "compact-2026-01-12"],
    context_management={"edits": [{"type": "compact_20260112"}]},
    cache_control={"type": "ephemeral"},
)
r = client.beta.messages.create(
    model=MODEL, max_tokens=2048, messages=messages, **kw
)
```

Both beta names appear in the list. This is how the Claude Cookbook runs server-side compaction at its default trigger.